**Q: Zoom Cobrowse SDK, JavaScript. How do I create the instance?**

Call the `ZoomCobrowse` constructor with `new` and pass it a config object. The Cobrowse SDK API reference in the partner-built Zoom plugin, part of Anthropic's knowledge-work-plugins repository, gives the line as:

```javascript
const cobrowse = new ZoomCobrowse(config);
```

Here `config` carries the options that the reference lists: `sdkKey`, `token`, `features.annotations`, `masking.selectors`, `byop.enabled` and `byop.pin`. The resulting `cobrowse` object is what the reference's later examples work with. Methods such as `cobrowse.startSession()` are called on it, and event handlers are attached to it through `cobrowse.on(...)`.